**Q: No evals, Claude API bill too high. What do I try first?**

When nothing measures quality for you, work through a fixed checklist of cost levers:

1. Caching
2. Input trim
3. Agent-loop hygiene
4. Output
5. Batch
6. Effort
7. Model

Prompt caching opens the list and the choice of Claude model closes it. The model sits at the end because swapping it is the riskiest change when you have no eval (a scored test set) to tell you whether quality held. Teams that do have an eval use a different order, in which model and effort are explored early.